Priya is an IT administrator whose company just acquired a smaller firm. She has to bring the firm's web addresses over, renew one that is about to lapse, point the rest at new servers, redirect an old address, and replace the listed contact person.

The Porkbun MCP server, the official plugin that turns the Porkbun v3 API into tools for AI agents, lets her do this work from her assistant. Through it an assistant can register, renew and transfer domains. It can manage DNS and DNSSEC records and retrieve SSL bundles. It can also configure nameservers, glue records, URL forwarding and domain contacts.

For Priya's list, `transfer_domain` handles the move, `renew_domain` the renewal, `update_nameservers` the new servers, and `update_contacts` the contact change. URL forwarding covers the redirect.